**I see `node-local-dns` pods on GKE, but the console says Cloud DNS. Which `gke` value wins for the Claude Managed Agents chart?**

Cloud DNS decides it. When a Google Kubernetes Engine (GKE) cluster uses Cloud DNS, the values file of the `cma-sandboxes` Helm chart for Managed Agents (beta) takes this top-level setting, with or without NodeLocal DNSCache:

```yaml
gke: {dns: cloudDns}
```

Autopilot clusters use Cloud DNS, so they get the same line. On a Standard cluster, read the **DNS provider** field on the cluster's page in the Google Cloud console. The pod check matters when the provider is kube-dns: `node-local-dns` pods in `kubectl -n kube-system get pods` mean that the cache runs, which calls for the `nodeLocalCache` setting. With kube-dns and no cache, omit `gke` entirely.